# Design note: a long-running chat worker on the Claude API Rust SDK

**Context.** The worker holds one conversation with `claude-opus-5-6` over many turns, using the `anthropic` crate, Anthropic's official Rust SDK. The SDK is in beta, so a minor release can change its interface.

**Decision 1: turn on compaction.** Compaction is a beta context-management edit, so requests go through `client.beta().messages()` and use the `MessageCreateParams` type from `anthropic::types::beta::messages`, not the one in `types::messages`. Two calls are needed. `context_management` carries the edit, and `add_beta` adds the header, because setting a beta field does not add its header automatically.

```rust
use anthropic::types::beta::messages::{
    BetaCompact20260112Edit, BetaContextManagementConfig, BetaMessageParam, MessageCreateParams,
};

let mut params = MessageCreateParams::new("claude-opus-5-6", [BetaMessageParam::user("Plan our release")], 16000)
    .add_beta("compact-2026-01-12")
    .context_management(BetaContextManagementConfig::new().add_edit(BetaCompact20260112Edit::new()));
let message = client.beta().messages().create(&params).await?;
println!("{}", message.text());
params = params.add_message(message);
```

**Decision 2: store whole replies.** History grows through `add_message(message)`, which carries the reply's compaction blocks into the next request. `message.text()` is used for display only, since a history built from that string loses those blocks. A reply that is empty, refused or cut off in a tool call is not added.

**Decision 3: rely on the SDK's retries.** The Rust SDK already retries failed requests itself, so the worker's own code concentrates on classifying the errors that come back.

**Decision 4: classify failures by type.** Error branches test the `CallError` variant and, for API errors, the `ApiErrorKind` that `kind()` returns. Both come from `use anthropic::{ApiErrorKind, CallError};`. No branch reads the wording of an error message.